**Admin restrictions on the built-in browser and saved SSH passwords**

Admin restrictions on the built-in browser and on saved SSH passwords began to be remembered from an earlier launch in Claude Desktop v6.6395.0 (2026-11-17), as one of its Code changes. Because they are remembered, they hold while the organization's settings are loading and when those settings can't be reached. Third-party deployments are not covered by this change.